One of Rafael's cleanup commands never ran while Claude was tidying his data folders, and no prompt appeared asking him about it. His admin wants to know which outcomes a policy can control.

Rafael uses Claude Desktop 19.39161.1 or later with Claude Models on Google Cloud (Anthropic managed). In the Claude tab's **Manual** mode, the inference provider reviews Claude's shell commands. If the review flags a command, it doesn't run, and Claude doesn't ask the user.

A command that gets no verdict is different: the `builtinToolPolicy` configuration decides. By default the command runs, although Claude can refuse it if the request's content prevented the review, for example because the request was too long. If the admin sets `Bash` to `"ask"` in `builtinToolPolicy`, Claude asks the user first for these no-verdict commands. Flagged commands still don't run.